The Discover phase of openshell-policy (anthropics/claude-quickstarts) runs with proposals on, and its threat model is explicit about injected instructions there. A Claude Managed Agents agent following them is held by the ceiling, its signed maximum access, and nothing tighter: it can ask for each ceiling rule and be given it. A person reads the diff before any of it reaches other sessions. Neither `grow`, which decides proposals, nor the "used it" test in `promote` counts as a control, because the agent decides what it uses.